A combinatorial sensing model, compared to piano chords, emerged after a search for a steroid's single receptor ran into a crisis: the steroid turned out to bind multiple receptors at different affinities. Reframing the question as how a finite pool of receptors senses infinite lipids led to the model. The Adversity Response Planning skill in Anthropic's Bio-Research plugin recounts this as its Steroid Receptor Study example and rates the outcome as more interesting than "receptor X binds steroid Y".